**With Workable connected to Claude, I describe what I want in ordinary words and it actually gets done in Workable, correct?**

That matches what the Workable listing on the Claude marketplace claims. It says the Workable MCP server, the piece that connects an AI assistant directly to Workable, "turns natural language into real actions across your recruiting and HR operations." Three example uses are named in the listing: sourcing talent, tracking approvals and pulling workforce insights. The published tool list includes action tools alongside retrieval ones, for instance `create_candidate`, `move_candidate` and `update_department`.